Knowing that a Zoom bot has really entered a meeting takes more than a successful return from `Join()`. In the partner-built Zoom plugin's Linux Meeting SDK example, `SDKERR_SUCCESS` only means the call went through, and the outcome arrives later through `onMeetingStatusChanged`. The bot typically blocks on a `std::condition_variable`, guarded by a mutex, calling `wait_for` with `join_timeout_ms` as the limit. That wait lives in the method `waitForJoinCallback`.

```cpp
// Join() call succeeded, wait for callback
if (waitForJoinCallback()) {
    cout << "[JOIN] Successfully joined meeting!" << endl;
    return true;
}
```